A pull request at an online bookstore contains a config file with a long secret pasted into it. The author explains that he wanted a copy saved "in case it dies when our owner retires next month." The secret lets a nightly job list the company's Claude add-ons.

His worry is unfounded, and the commit should be dropped. The job uses the Plugins API for Claude Enterprise organizations, and its Enterprise Admin API key belongs to the organization. The key keeps working after the person who created it leaves. It should not be shared or checked into source control.

Anthropic's Plugins API examples read the key from the `ANTHROPIC_API_KEY` environment variable. With that variable set on the job runner, this Python SDK code holds no secret:

```python
client = anthropic.Anthropic()

plugins = client.organization.plugins.list(owner_type="organization", limit=20)

for plugin in plugins:
    print(f"{plugin.id}: {plugin.name}")
```